**Dynamic filtering: the input-token lever for web fetch**

Dynamic filtering belongs to the web fetch tool on the Claude API. Its job is to keep page boilerplate out of Claude's context when a web page is fetched, so those tokens are not carried as input. In a cost review it is the lever matched to fetched web pages, and it follows the principle of progressive disclosure: send the model what the task needs and let it fetch the rest.